**I'd like to measure whether time cues really affect my lead-and-helpers team. Which setups does the Claude Cookbook latency recipe let me compare?**

The recipe "Multi-agent teams under latency pressure and budgets" gives three arms:

1. **No clock at all.** Agents see no elapsed-time line.
2. **The clock with latency pressure.** Every agent sees a line such as `[elapsed 252s]` before each turn, and one sentence saying that time matters ends the task prompt and every helper's brief.
3. **The clock with a latency budget.** The line carries a budget in seconds, such as `[elapsed 252s / 600s]`, with no added prompt text.

The default model is `claude-fable-5-1`. The approach has not been fully tested on Claude Opus 5 and earlier models, so the comparison may come out differently there.